**Q: When the privacy-legal plugin's reg-gap-analysis skill compares a regulation with "what we currently do", where does it get that picture of the company?**

The skill, from Anthropic's claude-for-legal repository, tells Claude to load the current state from the plugin's config file, `~/.claude/plugins/config/claude-for-legal/privacy-legal/CLAUDE.md`. Three parts of that file matter:

- `## Privacy policy commitments` holds what the company has publicly promised.
- `## Regulatory footprint` holds what already applies to it.
- The systems list under `## DSAR process` shows what it actually does operationally. DSAR stands for data subject access request.

The comparison is not limited to the config file. It also draws on the practices documented in the company's PIAs, its privacy impact assessments.